Not everything that arrives on the event stream of a Claude Managed Agents session has an identifier. A loop that tracks handled events by ID, as a reconnecting client does, therefore needs a guard as its first step. In TypeScript that guard is `if (!('id' in event)) continue`. The items it filters out are live previews, which are sent without an `id`.